**Excel-facing skills in Claude for Legal**

Four skills in Anthropic's claude-for-legal repository produce Excel workbooks. `corporate-legal:tabular-review` writes a multi-sheet `.xlsx` file that includes a sources sheet. `litigation-legal:claim-chart` writes a claim chart laid out element by element, with citation columns. `corporate-legal:entity-compliance` writes the compliance register with deadline columns. `commercial-legal:renewal-tracker` exports the renewal register, sorted by cancel-by date. The repository's README says these workbooks open cleanly.